Tom writes grant applications, and he notices that Claude knows his formatting preferences without being told again. He is curious what has been written down about him and in what form. The feature behind this in Claude Desktop on third-party (3P) is memory, and it is stored as files in the application-data directory under `local-agent-mode-sessions/.../memory/`. That folder has two parts. One is `CLAUDE.md`, an instructions file. The other is a nested subdirectory, also called `memory/`, which contains Markdown notes that Claude writes about the user's preferences, projects, and feedback. To see what was noted about his formatting habits, Tom looks in that inner `memory/` subdirectory. On Windows, he starts from `%LOCALAPPDATA%\Claude-3p\`.